Suppose an email with a blocked Microsoft Purview label is quoted inside a reply that has no blocked label. The quoted passage is then outside the block in Claude for Outlook, and the same holds for a forward or a draft. What decides the outcome is the label on the reply, forward, or draft itself: only when that item has a blocked label is its quoted text covered. This is a limit of sensitivity label blocking, which Enterprise plans offer to members who sign in through their Claude organization.